The Informatica Data Exploration MCP server, listed in the Claude marketplace, sits one layer below the planner MCP. That position lets a caller invoke discovery directly. It is meant for callers who already know that they want to explore data in Informatica's IDMC, as opposed to running a whole plan.